The change-approval form at an elevator-servicing company asks for preconditions. An engineer is filling it in to disconnect an Amazon S3 bucket from Anthropic for good, now that the internal parts-lookup assistant on Claude Platform has stopped using it.

The change is the deletion of a storage destination in Enterprise Frontier Safeguards (EFS, in beta), and two preconditions belong on the form:

1. `slab/` and `media/` are empty. This covers both places they can appear, the top of the bucket and under `safeguards-data/`. Reaching empty is mostly a matter of waiting, because deleting objects early loses data.
2. Anthropic still has access to the bucket and keeps it until the delete finishes. Anthropic looks in the bucket first, so the IAM roles come off only afterward.

On Claude Platform, the delete is available only if Anthropic's records show that the organization uses Claude for internal tools alone.